An HTTP `202` response containing a `status` of `success`, the message `Event processed` and a `dedup_key` is what PagerDuty returns for an alert event, as described in the claude-tag-plugins `pagerduty-api` skill. Triggering an alert, acknowledging one and resolving one all go through the single endpoint that gives this response, `POST /v2/enqueue` in the Events API v2.

```json
{"status":"success","message":"Event processed","dedup_key":"..."}
```